Domain verification for the Compliance API Activity Feed is done through the **Verify your domain(s)** step of Set up single sign-on (SSO). It marks the moment when recording of account-level activities, those belonging to a member's account, begins for that domain, and earlier activity is not backfilled. Each subdomain needs its own verification, so `example.com` leaves `eu.example.com` uncovered. Where the parent organization requires SSO, the requirement then applies to everyone with an address on the domain.